**`rate_limit_error` on Managed Agents endpoints**

`rate_limit_error` is the error type returned with HTTP status 429 by Claude Managed Agents (beta) endpoints. It means that too many requests were sent. For retry timing, the client checks the rate limit headers. Managed Agents endpoints have per-organization requests-per-minute (RPM) limits, which are separate from the Messages API token limits.